`traces/<id>_rep<k>.json` enables click-through from a case to its conversation in the claude-api skill's eval report. Each such file is a per-case transcript, written by the eval's runner as a JSON list of turns. All variants of the Claude app need them, whether the directory is `baseline` or a later `v<N>`. When the trace files are missing, the report has no click-through, and the app's behaviour cannot be audited case by case.